An IT help desk manager wants one saved Jira Cloud search that every technician can open to see their own tickets touched today. He does not want a copy per person or a date to edit each morning.

JQL, Jira's query language, has functions that stand in for fixed values. The JQL reference in the jira-api skill of claude-tag-plugins lists the user-related functions `currentUser()`, `membersOf("group")`, `currentLogin()` and `lastLogin()`, and the time functions `now()`, `startOfDay()`, `endOfDay()`, `startOfWeek()`, `startOfMonth()` and `startOfYear()`. In `membersOf("group")`, a real group name replaces `group`.

His search combines two of them:

```
assignee = currentUser() AND updated >= startOfDay()
```

For a weekly view he can replace `startOfDay()` with `startOfWeek()`. The query can be stored as a saved filter with `POST /rest/api/3/filter`, whose body takes `name`, `jql`, `description` and `favourite`.